`is_error` tool results cannot be used when the Claude TypeScript SDK's streaming beta tool runner meets tool-input JSON that it cannot parse at all. Such a result reports a failed tool call back to Claude and must name a `tool_use_id`. Here the `tool_use` block never completed, so no such ID exists. The `for await` loop over the runner rejects instead. Catch that rejection, rethrow API errors, and re-issue the turn with a new runner built from `runner.params`, capping consecutive failures.